Replacing an organization webhook endpoint's signing secret from a terminal takes a webhook endpoint ID, an API key and no request body. With `WEBHOOK_ENDPOINT_ID` and `ANTHROPIC_API_KEY` set, this curl command does it:

```bash
curl https://api.anthropic.com/v1/organizations/webhooks/$WEBHOOK_ENDPOINT_ID/regenerate_signing_secret \
    -X POST \
    -H 'Content-Length: 0' \
    -H 'anthropic-version: 2026-10-21' \
    -H 'anthropic-beta: webhooks-2026-10-07' \
    -H "Authorization: Bearer $ANTHROPIC_API_KEY"
```

Keep the output, because the previous secret stops working right away and the new one is shown only here. The command calls the Claude API's beta operation Regenerate Organization Webhook Endpoint Signing Secret.